**The research lead's own duties and tools**

The research lead is the coordinating agent of a Claude Managed Agents (beta) research session, running on `claude-opus-5-6` above a cheaper worker. Verification and the final synthesis remain its own work. It spawns a copy of itself only for a sub-analysis that needs its full capability. To verify sources itself, it has `web_fetch` and `web_search` enabled in the `configs` of its `agent_toolset_20260401`. The Python SDK call below shows those parts and omits the `multiagent` block.

```python
lead = client.beta.agents.create(
    name="Research lead",
    model="claude-opus-5-6",
    system="Keep verification and the final synthesis for yourself; spawn a copy of yourself only for a sub-analysis that needs your full capability.",
    tools=[{"type": "agent_toolset_20260401",
            "default_config": {"permission_policy": {"type": "auto"}},
            "configs": [{"name": n, "enabled": True} for n in ("web_fetch", "web_search")]}],
)
```